`file.id()` and `resource.id()` are separate identifiers for a file attached to a Managed Agents session through the beta resource methods of the Anthropic Java SDK. The first comes from the upload and is used to attach the file. The second, such as `"sesrsc_01ABC..."`, comes back from `resources().add(...)` and is what `resources().delete(...)` expects.

```java
var resource = client.beta().sessions().resources().add(session.id(), ResourceAddParams.builder()
    .betaManagedAgentsFileResourceParams(BetaManagedAgentsFileResourceParams.builder()
        .fileId(file.id())
        .build())
    .build());

client.beta().sessions().resources().delete(resource.id(), ResourceDeleteParams.builder()
    .sessionId(session.id())
    .build());
```